A knitting-pattern app saves the stitch chart that a remote tool draws. Its Python code assumes fixed positions: first block of the response, second item inside it. Some calls crash on a list of tools, others on a sentence.

Responses from the MCP connector, the beta Messages API link to remote Model Context Protocol servers, need a `type` check at two levels. With `mcp-client-2026-11-21`, a response can begin with `mcp_tool_listing` blocks that record a server's tools, so the `mcp_tool_result` block must be found by type. Inside it, an image the API leaves out is replaced by a `text` block, so each item needs checking before it is read as an image:

```python
charts = []
for block in response.content:
    if block.type == "mcp_tool_result":
        for item in block.content:
            if item.type == "image":
                charts.append(item)
```

An empty `charts` list tells the app that no picture arrived.